**Letting a few runners call Anthropic directly**

An IT administrator has fenced her Claude Code self-hosted runners on Kubernetes so they reach only the self-hosted Agent Proxy (public beta). Some runners still register directly with the Anthropic API, and the fence blocks them.

She reopens direct API access with a second NetworkPolicy. She copies the `ipBlock` form of `claude-runner-egress`, the policy that forms the fence, and applies it with these values:

* `name`: `claude-runner-direct-api`
* `podSelector`: `direct-api: "true"` as the only `matchLabels` entry
* `cidr`: the Anthropic API's IPv4 inbound range
* `port` under `egress`: `443`

Only the runners she starts that need this access get the `direct-api: "true"` label and an `api.anthropic.com` entry in `hostAliases`. They keep their `egress: agent-proxy` label as well. While the access is open, sessions can also reach the Anthropic API directly.